Ingrid, a security engineer at a health insurer, has been asking employees for screenshots whenever she needs to review what happened in a Claude session. She wants to read that activity programmatically.

The Compliance API fits. Under the unified HIPAA configuration on an Enterprise plan, it reads chat activity, and it reads local Claude Code and Cowork sessions for up to 30 days, or for the organization's retention period if that is shorter. It also reads cloud sessions.

Two conditions apply. The Compliance API must be on for the organization. Also, Claude Code sessions aren't captured while the organization has zero data retention (ZDR) for Claude Code, and applying the unified configuration doesn't remove ZDR. If ZDR is still in place, Ingrid's organization should contact its Anthropic account team, which helps with the switch.